The IT queue at a grocery-delivery company gets one ticket for each administrative change in its Claude organization. After a network timeout the poller tried again, and the queue filled with twin tickets. The developer's patch compares timestamps to guess which ones are repeats.

Repeats are expected from the Activity Feed of the Claude Compliance API. Delivery is at-least-once, which means a retry after a partial failure can re-deliver activities that were already stored. The value to deduplicate on is each activity's `id` field, so the timestamp guess can be removed. In Python, with `page` as a parsed response from `GET /v1/compliance/activities`, `seen_ids` as the poller's durable store and `open_ticket` as its own function:

```python
for activity in page["data"]:
    if activity["id"] in seen_ids:
        continue
    open_ticket(activity)
    seen_ids.add(activity["id"])
```